# MCP Task or ordinary MCP tool call: what changes and what doesn't

Claude Managed Agents (beta, header `managed-agents-2026-04-01`) can handle an MCP tool call in two ways. An ordinary call has the usual time limit for an MCP tool. An MCP Task is a call that the MCP server runs as a longer job, while the agent is free to do other work.

| Question | Answer for an MCP Task |
| --- | --- |
| What does it need? | A session with async tools, plus an MCP server that supports the MCP Tasks extension and protocol version `2026-07-28` |
| Who picks which calls qualify? | The MCP server |
| How long can the call stay open? | Up to 24 hours |
| When does the script get the result? | When the MCP Task ends |
| Are there special events? | No, they match any other MCP tool call, and `agent.mcp_tool_result` comes when the call ends |
| Can the agent watch progress? | No, even if the MCP server reports it |
| What is the thread's status? | `running`, so runtime accrues |

Two rows deserve extra attention. A task that takes ten hours holds its thread in `running` for those ten hours, and runtime accrues throughout. The 24-hour limit also bounds the call, not necessarily the job. Anthropic's server keeps checking the task's status until it ends, and at the time limit it closes the call with an error result without asking the MCP server to cancel. It behaves the same way when the MCP server rejects a status check or when status checks keep failing. In each case the work might still complete on the MCP server.